"Is it already on for us?" and "How do we get it?" lead to the same person. An organization that wants an audit record of human access to its covered Claude content by Anthropic personnel, or that is unsure whether such a record is being produced today, is asking about Access Transparency, a feature for eligible customers delivered through the Compliance API. In either case the contact is the organization's Anthropic account representative.